Given the forecast "Morning fog, then sun. High of 64°F, wind 15 mph." from the `get_weather` tool, `claude-opus-5-6` turns it into packing advice in Anthropic's Claude Messages API example: "Bring a windbreaker, sunglasses, and water." The advice is the sole content block, of type `text`. The message carrying it has a fresh `id`, `msg_018gCsTGsXkYJVqYPxTgDHBU`, and reports `"stop_reason": "end_turn"`. Those traits describe the second and last response of the two-request tool loop.